Query validation belongs in your own service when it sits behind the Claude Tag Custom Gateway sample (anthropics/claude-tag-wif-gateway-sample), because the gateway does not read or check the query at all. What your service receives is the caller's query string as sent, with any repeated names, the original ordering and the original encoding intact. Percent-encoding is applied by the gateway only to characters a URL cannot carry.